Eleven tools for working with hiring data appear together on one Claude marketplace page. Four have "interview" in their names: `get_scheduled_interviews`, `get_interview_context`, `get_interview_summary` and `get_interview_guide`. The remaining seven are `search`, `get_call_ai_notes`, `get_transcripts`, `get_candidate_summary`, `get_scorecards`, `get_job_description` and `get_coaching_report`. This set of 11 belongs to the BrightHire listing.